# Questions engineers ask about Claude Tag and their code

Claude Tag is used from Slack by mentioning `@Claude`. The GitHub answers below apply to repositories that an admin granted for the channel.

**The author of this module is away. Can I still find out how it works?**
Yes. Claude clones the repository, reads the code, and replies in the thread, so the author isn't interrupted.

**How can I check that the answer is right?**
Ask for the files. The file names serve as proof that anyone in the thread can open:

```text
@Claude in acme/data-pipeline, how does the export retry logic decide when to give up? Name the files involved.
```

**Can it tell me who changed something, and when?**
It can, because the clone carries the repository's full commit history. Ask when a behavior last changed, which commit changed it, and who wrote that commit. For questions about who owns a path, Claude also reads the `CODEOWNERS` file if the repository keeps one.

**Will following a pull request notify me on every update?**
That depends on the wording. This prompt requests a tag only when something fails, so passing runs are posted in the thread without notifying you:

```text
@Claude subscribe to PR #519 in acme/data-pipeline. When CI finishes or a review arrives, post here, and tag me if anything failed.
```

**Our project is on GitLab. What works there?**
Once an admin connects GitLab with an access token, Claude uses the GitLab API to read projects, manage issues, and comment on merge requests. The GitHub connection is the one that lets Claude clone a repository.